The maintainer of a help-desk product found a .NET library that would save weeks of work, but its methods accept only Microsoft's common chat interface. The product calls Claude, and the maintainer has started sketching an adapter class.

That adapter already ships in the Anthropic C# SDK. The SDK provides an implementation of `IChatClient`, the chat interface defined in the `Microsoft.Extensions.AI.Abstractions` library. As a result, `AnthropicClient` can be used with other libraries that integrate with these core abstractions, and so can `Anthropic.Services.IBetaService`. The `AsIChatClient` method takes a model name and exposes the client through the interface:

```csharp
using Anthropic;
using Microsoft.Extensions.AI;

AnthropicClient client = new();

IChatClient chatClient = client.AsIChatClient("claude-opus-5-6")
    .AsBuilder()
    .UseFunctionInvocation()
    .Build();
```

The resulting `chatClient` is the object to hand to the library. Tools from the MCP C# SDK (`ModelContextProtocol`) are one example of what works this way.